Teachers using a school-timetable assistant see "I'm generating the schedule now" and then nothing. The solver finishes four minutes later, but the Python process has already exited. Its loop condition is:

```python
while stop_reason == "tool_use":
```

The assistant uses async tools on the Messages API with `claude-opus-5-5`: it answers the solver call with `status: "running"`. Claude may then tell the user something and end its turn without calling a tool. That is normal and doesn't end the work. This loop quits at that point, and so would a loop that stops on `end_turn`.

The API doesn't report which calls are running, so the application tracks them. If one is still running when Claude ends its turn, the loop waits for it and sends the result in a new `user` message:

```json
{ "role": "user", "content": [
  { "type": "tool_result", "tool_use_id": "toolu_01", "content": "Schedule ready." }
] }
```